After downloading his quarterly deck from Claude as a PowerPoint file, a financial analyst clicks the revenue chart to fix a number and finds that it behaves like a photo. One slide also seems to be missing.

Both results are expected when a Claude Slides deck, one built in a conversation with Claude, is downloaded as PowerPoint. Text boxes, tables, pictures, slide backgrounds and speaker notes remain editable there. Charts, icons and shapes become pictures. Slide transitions are left out, and so are skipped slides, the ones marked with Skip slide so that they stay in the deck without being presented or downloaded. The analyst can go on editing his tables and notes in PowerPoint. For the chart, he returns to the deck in Claude, asks Claude to update it, and downloads again.